**Q: I track supplier escapes. My read is that in Claude for Manufacturing the escape-to-RFQ time isn't owned by any one skill. Have I got that right, and who owns which part?**

You have it right. The escape-to-RFQ metric belongs to Chain 5, supplier escape to alternate source, and its window runs from escape detected, to the supplier-caused determination, to the RFQ (request for quote) being issued. No single skill controls that whole window, so the metric is segmented.

The `ncr-writeup` skill, which writes the nonconformance report, opens the metric. In the first segment it owns detection and containment speed, alongside the investigation time of `root-cause-capa`. The second segment belongs to `supplier-quote-request`.